You added a workspace for a prototype in Claude Models on Google Cloud (Anthropic managed), and now it needs a better name or is no longer used. Open the Claude Console, go to **Settings > Workspaces** where you created it, and rename or archive it there. This works for every workspace except the one that setup created with your Anthropic organization, the Default Workspace.